**`handle_item()` on the environment worker (Anthropic Python SDK)**

`handle_item()` is a method of the beta, async-only `EnvironmentWorker`. It processes a single work item from a self-hosted environment that has already been claimed, doing the same setup and tool execution the worker does for each session. Called with no arguments, it reads four environment variables: `ANTHROPIC_WORK_ID`, `ANTHROPIC_ENVIRONMENT_ID`, `ANTHROPIC_SESSION_ID` and `ANTHROPIC_ENVIRONMENT_KEY`. The `ant beta:worker poll --on-work` command sets all four. Below, `client` is an `AsyncAnthropic` instance and `tools` is your tool list.

```python
await client.beta.environments.work.worker(workdir="/workspace", tools=tools).handle_item()
```